**We're moving a pipeline with 150,000-token prompts to Claude Haiku 5.5. Anything to watch on cost?**

Yes, because Claude Haiku 5.5 is the exception to the usual rule. On the Claude API, long-context requests are billed at standard pricing, but on Claude Haiku 5.5 prompts over 100,000 tokens cost more. Your 150,000-token prompts are past that threshold, so they would be charged at the higher price. A prompt of 80,000 tokens on the same model would not cross the line. Factor this in when you compare Claude Haiku 5.5 with other Claude models for the pipeline, since on those models a long-context request stays at standard pricing.